At a sailing-lesson booking company, the backend answers customer questions through the Claude Messages API, the office manager uses Cowork, a marketer relies on Claude in Chrome, and the founder keeps a personal Claude Max plan. A developer is asked whether the log of Anthropic staff views reflects all of this.

It does not. Access Transparency, the Claude Platform feature that gives eligible customers an `anthropic_access` activity in the Compliance API Activity Feed for each human view of covered content, excludes Claude for Enterprise and Claude Apps. That group consists of claude.ai Enterprise seats, Claude for Work, Cowork and Claude in Chrome. The consumer plans Claude Free, Pro, Max and Ultra are excluded too.

Of the four uses, only the backend's Messages API prompts and responses can be covered, subject to the feature's eligibility tables and remaining exclusions.